**Why an MCP server might end up with its own API key and integration code**

Holding an API key, handling authentication, managing costs and writing all the Claude integration code are four burdens that can fall on a Model Context Protocol (MCP) server. They appear when the server is given direct access to Claude. The design is functional, though it makes the server significantly more complex. A developer takes on these burdens by choosing direct access over sampling, the MCP feature in which the connected client calls Claude on the server's behalf.